`More results: call again with offset=20.` is the kind of closing line that tells a reader how to fetch the rest of a paginated result from an MCP tool. It names the `offset` argument that list and search tools accept and gives the value for the next call. Anthropic's mcp-builder skill offers this wording as an example in its SDK v2 guide for Node/TypeScript servers, where the advice is to finish the text this way when a tool responds in Markdown mode.